A per-workspace Messages API request is the test for whether a customer-managed encryption key works in a particular Claude Platform workspace. Send one in every workspace that uses the key, each with an API key that can act there. One result doesn't stand in for the rest, because your key management service (KMS) can accept some workspaces and refuse others, as an AWS key policy that lists workspaces might. This check is part of responding to `external_key` events from organization webhooks (beta, Claude API).